**Choosing an API key in the Claude Console: a decision guide**

For API accounts, Anthropic's changelog announced two account-tied key types that can be created in the Claude Console: personal keys and service account keys. Three questions sort out which key fits a given job.

**1. Which event should end the key?**
A personal key is tied to its user and stops working once that person leaves the organization. A service account key is tied to a service account and stops working once that service account is archived. If a key should end with one person's membership, the personal key behaves that way. If the ending point should be the archiving of a service account, the service account key is the match.

**2. How far should the key reach?**
Both kinds offer the same two options. A key can be scoped to one workspace. Alternatively, it can work on admin endpoints and across every workspace the account can reach. Work that stays within a single workspace fits the first option, while work that calls admin endpoints or spans several workspaces calls for the second. Under the wider option, the workspaces covered are those that the user or service account behind the key can reach.

**3. Is a workspace API key still an option?**
It is. Workspace API keys remain supported in the Claude Console alongside personal keys and service account keys. Anthropic describes them as a legacy option.